# Feature map: which Claude capability each line of the entry point exercises

The entry point of Anthropic's Python orchestration mode example is short, yet it reaches every platform feature that the example depends on. Orchestration mode is a session switch that makes parallel subagent fan-out the default for substantive work.

```python
if __name__ == "__main__":
    task = (
        sys.argv[1]
        if len(sys.argv) > 1
        else "Explore the current directory, then give a thorough review: what it does, "
        "code-quality issues, and concrete improvements."
    )
    agent = ModeAgent(MODEL)
    print(agent.turn(task))
    agent.set_mode(False)
    print(agent.turn("Briefly summarize what you found above, no fan-out needed."))
```

**Choosing `task`** involves no API feature. A command-line argument wins when present, and otherwise the script requests a thorough review of the current directory.

**The first `turn`** runs with the mode on, using `claude-opus-5-6`, and touches four features:

- *Effort:* each request sets `output_config={"effort": EFFORT}` with `xhigh`, a level that the API accepts.
- *Mid-conversation system messages:* the mode reminder follows the user message. Availability varies by model and platform.
- *Tool use:* the loop passes tool definitions, handles `tool_use` blocks and returns `tool_result` blocks.
- *Bash tool:* the Anthropic-defined tool, executed locally.

**`set_mode(False)` and the second `turn`** reuse the same agent object. The mode is switched off, an exit notice is sent as another mid-conversation system message, and the model is asked to summarize what the first turn found.

The bash tool carries a warning. Commands authored by the model execute on your machine with no sandbox, because the example is intentionally small and intended for local experimentation. Sandboxing should be in place before the code is adapted for wider use.